The `truncated` flag tells you whether a tool block in a remote session transcript was cut short. The Compliance API (Claude Enterprise only) sets `"truncated": true` when a block runs past one of the byte caps, `tool_use_input_max_bytes` or `tool_result_max_bytes`. For `tool_use` blocks this matters to parsers, because a cut-off input is no longer valid JSON. Parse tool inputs only from blocks that were not truncated, or request the transcript again with a higher cap.